**Letter to a colleague moving from the Ruby agent to the PHP one**

Hello Priya,

You asked why the error check you know from our Ruby ticket-triage agent has no twin in the PHP storefront agent. Both use the tool runner, the beta SDK feature that executes Claude's tool calls, but the SDKs show tool results at different moments.

In Ruby, no hook returns the results. We step with `runner.next_message`, and when it returns, that turn's tools have finished and their results sit in `runner.params[:messages].last` as a user-role message that has not been sent. Our check looks like this:

```ruby
results = runner.params[:messages].last
if results && results[:role] == :user && results[:content].is_a?(Array)
  results[:content].each do |block|
    if block[:type] == :tool_result && block[:is_error]
      logger.error("Tool error: #{block[:content]}")
    end
  end
end
```

We log and let Claude handle the error, though raising there would stop the loop. The loop exits when `next_message` returns nothing or when `message.stop_reason != :tool_use`.

PHP gives you no such window. Its runner does not currently expose tool results before appending them. An exception thrown from a tool's `run` closure is caught and sent to Claude as a result with `is_error: true`. When you need to inspect or replace that error content, use the manual `pushMessages()` pattern.

For the wider picture: Python provides `runner.generate_tool_call_response()` and TypeScript provides `runner.generateToolResponse()`. C#, Go and Java are like PHP in having no hook for this at the moment. The Rust SDK has no tool runner, so Rust code uses the manual loop.

Regards,
Tomas